For two weeks, humans handle on-call as they normally would while Claude does nothing more than post drafts to a review channel. This is the shadow period, and paging remains off until it has ended and the team and the Claude organization Owner have reviewed it together. The assurance, along with the statement that the kit is propose-only and read-only, closes the template admin message in Anthropic's On-Call Kit that requests Claude Tag provisioning.